`budget_tokens` and `max_tokens` are tied together on the older Claude models that still accept a thinking budget. The budget has to be strictly smaller than `max_tokens`. A value that equals `max_tokens` or goes above it causes the Claude API to return a 400. This rule matters only where the field is accepted: Claude Opus 4.7 and Opus 4.8, for example, reject `budget_tokens` at any value and use `thinking: {type: "adaptive"}` instead.